A technical writer at a software firm is assigned the wording for an "are you sure?" pop-up that appears before automatic recaps get switched on in the company's Windows meeting app. A developer tells him the title and text already come from Zoom.

The confirmation dialog for enabling Zoom's Smart Summary is driven by `onSmartSummaryEnableActionCallback` in the Zoom Meeting SDK for Windows. The callback passes an `IMeetingEnableSmartSummaryActionHandler*`. The app reads the heading from `GetTipTitle()` and the message from `GetTipString()`, both returned as `const zchar_t*`. It shows the tip in its own UI and then calls `Confirm()` or `Cancel()`. The Zoom plugin in Anthropic's knowledge-work-plugins repository lays out that order:

```cpp
void onSmartSummaryEnableActionCallback(
    IMeetingEnableSmartSummaryActionHandler* handler) override 
{
    if (handler) {
        const zchar_t* title = handler->GetTipTitle();
        const zchar_t* tip = handler->GetTipString();
        // Show UI with tip, then:
        handler->Confirm();  // or handler->Cancel();
    }
}
```